An insurance company's PingFederate administrator finds that her server refuses the desktop app's login request. The public client was created without the Refresh Token grant type enabled, so the server rejects the `offline_access` scope.

For Workforce Identity sign-in in Claude Desktop on 3P with Google Cloud's Agent Platform (formerly Vertex AI), the app requests `offline_access` so that the identity provider returns a refresh token for silent renewal. The `inferenceVertexWorkforceOidc` object (since version 1.10628.0) has a boolean attribute, `omitOfflineAccess`, for providers that reject this scope. Setting it to `true` handles her case.

She should turn it on only because the provider rejects `offline_access` on this client. Without a refresh token the app cannot renew silently, so users sign in again each time the ID token expires, typically about once an hour.